**Reviewing a pull request that uses `mcp-client-2025-11-20` for a tunneled server.** *There are headers with later dates. Should I block the merge because this one won't count?*

The header is not a reason to block it. `mcp-client-2025-11-20` meets the required-header rule for MCP tunnels on the Messages API. So do `mcp-client-2026-09-15` and `mcp-client-2026-11-21`; any of the three qualifies.

MCP tunnels on Claude Platform are a research preview for reaching private Model Context Protocol (MCP) servers, and Messages API calls to them follow the standard MCP connector format. In your review, check the tunnel-specific part: the `url` in `mcp_servers` should have the host `<subdomain>.<your-tunnel-domain>`. Confirm too that the request is made in the workspace where the tunnel was created.